A software vendor sells a Claude-based research assistant to engineering consultancies. One of its larger customers asks whether Anthropic's safeguards offering for enterprises can come through the vendor, bundled with the product the customer already buys.

The arrangement that fits is offering Enterprise Frontier Safeguards (EFS) to customers. On December 17, 2026, Anthropic made it possible for approved companies to offer EFS to their own customers.

Three conditions shape the vendor's reply. The vendor itself has to be an approved company. The customer has to be eligible, since the offer extends only to eligible customers. Offering EFS was launched in beta. The vendor should also confirm that EFS is available on the platform where its product runs Claude before it promises anything in a contract.